**We use pnpm and commit `pnpm-lock.yaml` with our Claude Code plugin. A lockfile is a lockfile, right? Why were no dependencies installed?**

Claude Code accepts only certain lockfiles for its automatic dependency install and skips the install for the rest:

* `yarn.lock` or `pnpm-lock.yaml`: replace it with an npm lockfile, meaning `npm-shrinkwrap.json` or `package-lock.json`.
* `bun.lockb`: Bun's binary lockfile can't be checked, so ship a text `bun.lock` or an npm lockfile.
* A format Claude Code doesn't read: the file name alone isn't enough.

On that last point, an npm lockfile must have a `lockfileVersion` of `2` or `3`, which npm 7 or later writes. A `bun.lock` must have a `lockfileVersion` no higher than `2`.